**Pricing a measured latency search on the Claude API**

A measured latency search compares many speed changes to a Claude workload on an eval, always beside the baseline, meaning the current setup. Its price is worked out three ways, depending on how much has already run.

Before any request has gone out, the only evidence is token counts taken from the logs or the code. Multiply these by current Claude model pricing and present the result as a range labeled as an estimate. Once the baseline run is complete, the baseline is priced from its measured cost per request instead.

Every other configuration (one combination of model, effort and thinking) is priced from a small acceptance check: about twenty requests, spread over the task types, sent to confirm that the Claude API takes that configuration. Read three things from them: acceptance, tokens and seconds. They say nothing about quality. The plan also states which limit binds, dollars or minutes, and it is re-priced after each stage from what that stage really cost.

Part of the budget is reserved at this point. The reserve covers the final re-run, which is one fresh full pass over the eval, plus two rounds of removing each kept change once to learn its share. When money or time gets tight, the rest of the plan shrinks first and the reserve stays whole.

Some budgets cannot reach a final re-run at all. That should be said at the start, and the results are then directions with rough sizes: which are solid, which are hints, and what settling each would cost.